**Q: "Workflow" and "workflow run" look interchangeable in Claude Managed Agents. Are they? And does my agent sit blocked until the thing finishes?**

They name two different things. In Claude Managed Agents (beta, header `managed-agents-2026-04-01`), a workflow is a program that the agent writes. The program runs many agents in phases and combines what they return. A workflow run is the execution of that program, which the server carries out in the background.

The agent isn't blocked. While the run is in progress, the agent that wrote the workflow can carry on with other work or end its turn.

Workflows are controlled by the `workflows` setting in a `multiagent` block of type `multiagent_20261001`. That type isn't available on Amazon Bedrock, where the block takes only the `coordinator` type.